**Where should my Claude Code mod add its slash command so it's ready when I start typing?**

Register it in a `session.start` hook. Claude Code runs that hook before your first prompt, and runs it again after a reload. The same hook suits loading values saved by an earlier session from `$.store`, the key-value store that persists between sessions on your machine. Finish by returning `next(e)`.

```javascript
let count = 0

export function register(on) {
  on('session.start', async ($, e, next) => {
    await $.command.register({ name: 'hello-tabs', description: 'Open the hello-tabs pane' })
    const saved = await $.store.get('count')
    if (typeof saved === 'number') count = saved
    return next(e)
  })
}
```

This JavaScript adds `/hello-tabs` and restores the count if one was saved.